**Q: After Claude has acted on one of my temporary progress reminders, I should strip it out of the message history to keep things clean, shouldn't I?**

Leave it in. On the Claude API, a reminder sent as a turn-scoped system message carries `"clear_at": "next_user_message"`, so its instruction already ends at the next user message without any deletion on your part. In Anthropic's beta pattern for reminding a quiet agent, every reminder remains in `messages` for later requests. Keeping it there has two effects: the prompt cache continues to match, and the thinking blocks that come later remain valid. Anthropic's Python example only ever appends to `messages`, and it sends `mid-conversation-system-clear-at-2026-08-21` among its `betas` on each request.